**What is the gray italic text in the Claude Code prompt box?**

If gray, italicized words appear in the empty prompt box of the Claude Code chat panel in VS Code after Claude finishes answering, the extension is offering a next step. Press `Tab` to take the text, and then send it yourself. The offer has a cost: generating each one takes a short request in the background, which counts against plan usage limits or API costs. This feature is called a suggested prompt.